# A conversation about adding a second Claude model to a coding agent

**Priya:** Our agent's bill is too high. I'd like to route easy tickets to a cheaper model.

**Tomas:** Sweep effort on one model first. That parameter sets how much thinking, tool calling, and self-verification the model does. Run two or three levels on a sample of our tickets, and the resulting curve becomes the baseline that your two-model design must beat.

**Priya:** Can I flip the level halfway through a session?

**Tomas:** No. Changing top-level effort mid-session invalidates the prompt cache, which distorts the comparison. Use a separate session per level.

**Priya:** How wide is the range?

**Tomas:** On Anthropic's SWE-bench Pro subset, Claude Opus 5.5 solved 87.4% of tasks for $0.11 USD per task at `low`. Its default, `medium`, gave 92.8% for $0.21, and `high` gave 95.3% for $0.29. A single run at `xhigh` reached 96.7% for $0.74.

**Priya:** We use Claude Sonnet 5.5. Could we drop it from its default `high` to `medium`?

**Tomas:** On long-horizon coding you pay for that in accuracy. At `medium` it cost about 59% as much per task on the same subset and scored about 7 points lower. On Anthropic's internal agentic-coding benchmark it scored 62.7% rather than 77.8%. If our tests reliably flag failures, we can re-run just those at higher effort, which turns the tradeoff back into a saving. Each failure then takes two runs of wall-clock time.

**Priya:** And if I include `xhigh` or `max` in the sweep?

**Tomas:** At those two levels Claude Sonnet 5.5 may launch its own review rounds after finishing, adding time and tokens. Copy the prompt under "Thoroughness at `xhigh` and `max` effort" from the Prompting Claude Sonnet 5.5 guide into our system prompt, so the extra work stays on the task.